An application that starts sending a beta only at retry time has acted too late to get a credit token, because Claude Platform issues one only for a refusal whose request already had that beta. Any request with a chance of being refused should therefore carry it from the start. The header value is `fallback-credit-2026-07-01`, and it enables fallback credit, the beta feature that avoids paying twice to cache a conversation when a refused request moves to another model.